**I've been assuming a refusal midway through a tool call is a dead end for server-side fallback. True?**

Not when the request also enables Resumable Messages, the Claude API beta that uses the header `resumption-2026-10-08`. With both features on, a refusal inside a tool call can fall back to the fallback model.

Cleanup follows the usual rules for this combination. The refusing model's complete blocks remain in `content`, and an incomplete block doesn't, so take it off your display. On later requests, the API skips each tool call with no result that comes before a `fallback` block in the same `assistant` message, and you must not run a skipped call. One exception matters: a request that resumes a paused turn doesn't fall back.